**Q: As I read it, custom categories in the Claude Code Security Reviewer Action can describe business-logic flaws, like abuse of a refund flow, and not only technical bugs. Do I have that right?**

You do. The documentation for `anthropics/claude-code-security-review` suggests business-logic categories for domain-specific vulnerabilities, and its example is "Payment Processing":

```
**Payment Processing:**
- Transaction replay vulnerabilities
- Currency conversion manipulation
- Refund process bypass
```

Refund process bypass is one of the three checks, along with transaction replay vulnerabilities and currency conversion manipulation. A category like this goes in the text file named by the action's `custom-security-scan-instructions` input, and it extends the default scan.